**Will employees' Social Security numbers or bank details show up in the plan-payroll reports?**

They are not supposed to appear anywhere. The plan-payroll skill in Anthropic's Small Business plugin tells Claude not to reproduce four kinds of personal data for anyone: SSN, date of birth, home address and bank number. The ban covers all of the chain's outputs, not only the final recap, and the chain spans three skills, `cash-flow-snapshot`, `invoice-chase` and `payroll-prep`. This rule follows the plugin's shared file `shared/personal-data.md`, which the skill cites alongside the instruction.